`path_prefix` is an optional String field inside `find_one_by` on the Anthropic Terraform provider's `anthropic_beta_bedrock_memory` data source. It returns only memories whose path starts with the prefix, and leaving it out lists the whole memory store. The prefix must end with `/` and matches whole segments, so `/notes/` matches `/notes/todo.md` but not `/notes-archive/todo.md`. The value appears in request URLs, so it should not include secrets or personally identifiable information.

```hcl
find_one_by = {
  path_prefix = "/notes/"
}
```